After `terraform apply` finishes, a developer at a warehouse-robotics vendor spends an afternoon reading grants in Google Cloud, trying to judge whether Anthropic can reach the new bucket. There is a direct way to find out.

The bucket is for customer-owned storage in Enterprise Frontier Safeguards (beta), which keeps a workspace's Sealed Safety Data in your own cloud account. Activating it through Claude Platform's Admin API asks Anthropic to check the setup. Wait 10 minutes after the apply so that the grants take effect, then send the request. It has no body and needs only the `id` of the External Storage, Anthropic's record of the bucket. With the Python SDK:

```python
import anthropic

client = anthropic.Anthropic()

storage = client.beta.organization.external_storage.activate(
    "estrg_01SDCCSbTxrXDpWc1phhtcfK"
)

print(f"status: {storage.status.type}")
```

When the Cloud Storage bucket passes every check, the printed status is `available`.